A board member at a regional hospital foundation floated a $2M capital campaign, and Marisol, the development director, has to say whether it is worth commissioning a feasibility study. She wants to see what that number demands before anyone commits.

The Claude app fits this moment. When she types the goal, Claude draws an interactive gift pyramid inline in the conversation. A gift pyramid breaks a fundraising goal into tiers, starting from the lead gift (the largest one) and working down. Her prompt can be: "We're thinking about a $2M capital campaign. Show me what the gift pyramid needs to look like, meaning how many donors at each tier and how many qualified prospects I'd realistically need behind each one." The visual is meant for judging whether a campaign is feasible before saying yes to it or to a feasibility study.